**The life of an Asana task, step by step through the REST API**

This sequence uses the endpoints listed in the asana-api skill's reference, from Anthropic's anthropics/claude-tag-plugins repository. Throughout, writes send `{"data": {...}}` (optionally beside an `{"options": {...}}` object for `opt_fields` or `opt_pretty`), reads return `{"data": ...}`, and failures return `{"errors": [...]}`. The term `gid` means an object's string identifier.

1. **Creation.** `POST /tasks` needs `workspace`, `projects` or `parent` inside `data`. It can also carry `name`, `notes` or `html_notes`, `assignee`, `due_on` or `due_at`, `start_on`, `followers` and `custom_fields`.

   ```json
   {"data":{"workspace":"WORKSPACE_GID","name":"Draft release notes"}}
   ```

2. **Filing.** `POST /tasks/{task_gid}/addProject` adds the task to a project. Its body holds `project`, with optional `section` and `insert_before`/`insert_after`. `GET /tasks/{task_gid}/projects` then shows which projects the task belongs to.

3. **Adding watchers.** `POST /tasks/{task_gid}/addFollowers` takes `followers`, given as user gids, and `removeFollowers` reverses it with the same field.

4. **Reorganizing.** `POST /tasks/{task_gid}/setParent` re-parents the task using `parent` and optional positioning. `POST /tasks/{task_gid}/removeProject` takes `project` and removes the task from that project.

5. **Editing and completion.** `PUT /tasks/{task_gid}` replaces only the fields that are sent. Completing the task is one such update:

   ```json
   {"data":{"completed":true}}
   ```

6. **Deletion.** `DELETE /tasks/{task_gid}` moves the task to the trash.